Eight tools, whose names begin with five different verbs, make up one Claude plugin for interactive presentations. One starts with create (`create_presentation`) and one with show (`show_presentation_preview`). Two begin with get (`get_presentation` and `get_presentation_results`), two with list (`list_presentations` and `list_themes`), and two with modify (`modify_presentation` and `modify_presentation_settings`). Together they are the tool set of Menti by Mentimeter, as given on its Claude marketplace page.